**Every customer of ours gets their own subdomain for our MCP server. Do I have to submit a Claude directory listing per customer?**

No, one listing covers them all. When an MCP server's URL varies per tenant, as in `{tenant}.mcp.example.com`, you submit a single listing to Anthropic's connector directory with a URL pattern. Each user then enters their own URL at the moment they connect.

There's a condition on publishing: a listing with a URL pattern can go live only once it has the **Verified** label, one of the labels that Claude users see on connectors. The pattern has two further consequences to plan for. It limits the authentication options open to your server, and Claude doesn't transfer files for a listing of this kind.